An open source officer is midway through setting up a legal assistant when it asks for her company's licensing policy, which she cannot find today. She also worries it will rush past questions that need a written explanation. The cold-start-interview skill in the ip-legal plugin (Anthropic's claude-for-legal repository) covers both cases. When a question needs more than a quick tap, Claude is told to say "This one needs a typed answer — I'll wait." and not to move on until the user responds. For uploads and seed documents, such as a portfolio, enforcement playbook or open source policy, she has three choices: paste the contents, share a file path, or say "skip for now". A skip is not lost; the gap gets flagged in her practice profile, the configuration file the interview writes, so she can fill it later.